"Send us your client ID and secret so we can register you," says the onboarding form of a music-licensing catalog. For agents in Claude Managed Agents there is nothing to enter in those fields.

With workload authorization grants (beta, available by request), Anthropic sends the token endpoint a signed JWT identifying the agent and its organization, and it includes no client ID or secret. The catalog's OAuth authorization server therefore has to accept JWT bearer token requests, defined in RFC 7523, without client authentication. It must also let the team inspect the JWT's header and claims.

Two values belong in the authorization server metadata:

- `grant_types_supported` must include `urn:ietf:params:oauth:grant-type:jwt-bearer`.
- `authorization_grant_profiles_supported` can include `urn:ietf:params:oauth:grant-profile:wag` to advertise support for these grants. This entry is optional.